**Optilogic in the Claude Marketplace: An Overview**

Optilogic appears in the Claude Marketplace under the description "AI-driven supply chain design and decision intelligence." The plugin connects Claude to the Optilogic platform, which the listing presents as serving two purposes: making tactical decisions inside the supply chain that a company operates today, and designing the supply chain that it will need in the future.

The central idea is a live digital twin, meaning a working model of the user's current supply chain. According to the listing, agentic AI powers this twin by bringing together three methods: mathematical optimization, simulation and demand modeling. The decisions it supports run across the full planning horizon. At one end is day-to-day operational response, and at the other are long-term strategies for the network, transportation, inventory and production.

Several of the listed capabilities deal with how goods flow through the network. Optilogic says the platform can analyze demand down to the level of the individual SKU (stock-keeping unit, a distinct product item) and location, and then trace how the network serves that demand. It also says it can answer routing questions, both strategic and tactical, with the aim of cutting costs and improving service levels.

Other capabilities address the shape of the network itself. The listing states that users can run what-if scenario analysis on network design and sourcing models and can model the impact of tariff scenarios. They can also design network strategies and compare them across sourcing, manufacturing, distribution and nearshoring scenarios.